`fold-returns` is the branch on which the v1 change of the support-desk example run in Anthropic's anthropics/single-agent-loop-kit repository was made. That change folded the returns subagent into the main agent. It was run on 2026-10-08 with `KIT_MODEL=claude-opus-5` and `--reps 2`, meaning two reps per variant, and its results were compared with the baseline, the system as it started.